A timeout on the MCP client keeps a self-hosted worker in Claude Managed Agents (beta) from having to wait for the SDK's backstop when a call to a wrapped MCP server hangs. The backstop is the fallback limit that applies when the client has no timeout, and it varies by SDK. Until that fallback fires, the hung call does not turn into an error tool result. In Python and Go the wait is 325 seconds; in TypeScript it is about a minute.